Lindo AI's extension for Claude has five tools for working with websites, pages and blog posts: create_website, create_page, create_blog, publish_blog and list_websites. They are the first five of the ten tools named in the plugin's Claude marketplace listing. That listing presents Lindo AI as a website builder platform for agencies and says the extension creates this content using AI directly from Claude.